A design agency's operations manager saw a friend type @Claude in a work chat and get a task done on the spot. Before pitching it to the partners, she needs to know two things: whether their subscription covers it, and which chat tool it runs in.

What she saw is Claude Tag, the feature that lets people tag @Claude into a conversation and hand it real work. Claude Tag is available on two plans, Team and Enterprise, and it is in beta on both. It works in Slack today. If the agency uses Slack and has a Claude Team or Enterprise plan, it qualifies, and a Primary Owner or Owner of the Claude organization can set it up. Her pitch should mention the beta status alongside the plan requirement.